**Handover note: MCP tunnel host after last night's change attempts**

To the morning on-call, regarding the Claude Enterprise MCP tunnel on our single Docker Compose host.

I used the no-gap method, which runs a second Compose project from the deployment directory before stopping the first. The change was to files in `config/` only, so I edited those as the first step. Had it involved new images, I would have started at "Upgrade to a new release", which sets the images first. Remember that for the next upgrade.

Before starting, I confirmed the method's four conditions, including that the tunnel was below its tunnel client limit. A tunnel that isn't below the limit has to take the change with a gap.

The first attempt failed: the new proxy's log never showed `mcp-proxy listening`, because of a typo in my edit. I removed the new project and fixed the typo right away. Waiting wasn't an option, since the first project reads those same files when it restarts.

The second attempt passed every check. The new `tunnel-client` log had `relay authenticated` and no `at capacity` line, and no test call failed. After stopping and removing the first project, the final command updated `.env` with this part, where `NEW` held the new project's name and `OLD` the first one's:

```bash
sed -i."${NEW:?}" '/^COMPOSE_PROJECT_NAME=/d' .env && rm ".env.$NEW" &&
  printf '\nCOMPOSE_PROJECT_NAME=%s\n' "$NEW" >> .env && unset OLD NEW
```

You will therefore see a different `COMPOSE_PROJECT_NAME` in `.env`, and a plain `docker compose ps` lists the new project's containers.